**Following the newest model, and repeated sign-in notices**

Keeping a thread, a channel default or a DM on the newest model of a family is what choices like "Opus (latest)" are for. A second change addresses people who have not connected their Claude account: Claude used to go quiet after their first @mention, and now each @mention brings its private sign-in notice. Both items are Claude Tag entries in the changelog for Claude Code 2.1.284.